**`POST /rest/api/3/issueLink`**

`POST /rest/api/3/issueLink` creates a link between two Jira Cloud issues. Its body names the link type, the inward and outward issues by key, and a comment in Atlassian Document Format (ADF):

```
{"type":{"name":"Blocks"},"inwardIssue":{"key"},"outwardIssue":{"key"},"comment":{"body":<ADF>}}
```

The jira-api skill in Anthropic's claude-tag-plugins repository pairs it with `GET /rest/api/3/issueLinkType`, which lists the available types (`Blocks`, `Cloners`, `Duplicate`, `Relates` and custom ones), and with `GET/DELETE /rest/api/3/issueLink/{id}` for one existing link.